Whether a Claude API request streams determines if unbuffered tool input is relevant at all. A request that does not stream ignores the setting, and developers should leave it out. A request counts as streaming when it is made with `stream=True`, through `client.messages.stream(...)`, or by the beta tool runner with streaming on. Those requests are the ones where user-defined tools should by default have `eager_input_streaming: true`, unless the client cannot handle invalid JSON.